**Line-by-line commentary: the `issue_refund` function in Python**

This function runs in a Claude API application with async tools, whose results can arrive long after their calls. It executes when Claude calls the `issue_refund` tool.

```python
approved_refunds: set[str] = set()


def issue_refund(refund_id: str) -> dict[str, str]:
    if refund_id not in approved_refunds:
        return {
            "status": "failed",
            "content": f"Refund {refund_id} has no approval on record. Nothing was paid.",
        }
    # Your payment code goes here.
    return {"status": "completed", "content": f"Refund {refund_id} is paid."}
```

**The store.** `approved_refunds` is filled by the approval system. Nothing in the conversation can write to it: no value that Claude sends, and no text that a tool passes on.

**The signature.** The only parameter is `refund_id`. Claude names the refund, and the application looks up everything else.

**The `if` statement.** Claude keeps working while an async call runs. If the approval request is itself a pending call, Claude can reach `issue_refund` before the approver has answered. The membership test catches that early call, and it also catches a call prompted by text that merely looked like an approval.

**The first `return`.** A refusal is reported as `status: "failed"`, with `content` that gives the reason and confirms that no money moved. The agent loop puts both values in the call's `tool_result` block.

**The comment.** Payment code goes here under two rules: each refund is paid only once, and the amount and the payee come from the application's own record of the refund.

**The last `return`.** An approved refund ends with `status` set to `"completed"`. With the store empty, `issue_refund("refund_2abc3def")` never gets this far and returns the failed result.